**Q: I've been treating an `attendeeStatus` of 3 in the Zoom Web SDK as "this person is already in a breakout room." Have I got that right?**

You have. In the breakout-rooms reference of the Zoom plugin for Claude (anthropics/knowledge-work-plugins), the value 3 is labeled IN_BO and means the user is already in a room, so you should move them instead of assigning them. The reference recommends running this check before every assignment: call `ZoomMtg.BreakoutRoom.getUserStatus` with the `userId`, then read `attendeeStatus` from `response.result`.

```javascript
// Check before assigning
ZoomMtg.BreakoutRoom.getUserStatus({
  userId: userId,
  success: (response) => {
    const { attendeeStatus } = response.result;
    if (attendeeStatus === 3) {  // IN_BO
      // User already in a room - move instead of assign
    }
  }
});
```